`ant auth login` is the second remedy for 401 responses when you manage a Claude Console organization with a short-lived `org:admin` token. Use it if re-exporting the token into `ANTHROPIC_AUTH_TOKEN` didn't help. Repeat the same `ant` CLI login command that you originally ran, then rerun the `export`. For a sign-in made with `--admin` under the `admin` profile, that is:

```bash
ant auth login --profile admin --admin
export ANTHROPIC_AUTH_TOKEN=$(ant auth print-credentials \
  --profile admin --access-token)
```